**What limit is `exceeds limit 100` talking about? It's in the tunnel client log for our MCP tunnel (Claude Enterprise).**

It refers to the route limit, which your configuration has gone past. Routes are the entries that a connector URL's subdomain has to match for a request to reach your MCP server. You have three ways to resolve it:

* Remove routes.
* Move some of the routes to another tunnel.
* Ask your Anthropic account team about the route limit.

Should moving routes mean creating a tunnel, keep in mind that an organization can also reach a separate limit of 10 tunnels in claude.ai.